A data engineer reviews a command that her migration agent wants to run against a file of database changes. She reads the file, goes to lunch, and approves the command an hour later. What runs differs from what she read.

In Claude Managed Agents (beta, header `managed-agents-2026-04-01`), async tools let the agent call tools from scripts, and other calls can continue while one waits for confirmation. During her lunch, those calls can change files, the shell's working directory, and the shell's environment variables.

Her confirmation covers the call's input only. It doesn't cover the files or the shell state that the call reads when it starts. The command she allowed was unchanged, but the file it pointed to was free to change. Any review step she designs must expect files and the shell to shift during the wait.